Four values make up the on-demand quality report in the Zoom plugin's Windows Meeting SDK example: sent video, received video, sent audio and received audio. The video pair comes from `GetVideoConnQuality(true)` and `GetVideoConnQuality(false)`, and the audio pair from `GetAudioConnQuality(true)` and `GetAudioConnQuality(false)`. All four are written to the console, with a helper turning each into a label, while screen sharing is left unchecked. The code that gathers and prints them is `CheckQuality()` in the `QualityMonitor` class.

```cpp
std::cout << "=== Connection Quality ===" << std::endl;
std::cout << "Video: Send=" << QualityToString(videoSend) 
          << ", Recv=" << QualityToString(videoRecv) << std::endl;
std::cout << "Audio: Send=" << QualityToString(audioSend) 
          << ", Recv=" << QualityToString(audioRecv) << std::endl;
```